Lucia is building a timeline view for a research agent that hands work to helper threads. She searches each helper's stream for the user's answer to a sign-in request and never finds it.

For Claude Managed Agents on Amazon Bedrock (beta header `managed-agents-2026-04-01`), that answer is the `user.mcp_elicitation_response` event, the reply to an MCP server's `agent.mcp_elicitation` request. It lives in the primary thread's stream. To place it on the right lane, Lucia reads `session_thread_id`, which holds the id of the child thread that waited.

A null value needs care. The field is null when the primary thread itself made the tool call. It can also be null in the response to a send-events request, for an answer that the service did not apply. The event list holds only the answer that the service applied.